**Could the reviewing model halt production agents by its own decision?**

*Our ops lead is nervous that enabling risk detection on self-hosted Claude Managed Agents gives Claude a kill switch.*

Claude's role is to supply findings. Your server sends each new or changed session and the agent's setup to Claude, Claude sends findings back, and any pausing is done by your server.

The server pauses agents automatically only if you have turned on automatic pause. In that case it pauses an agent when a check finds three or more high-risk sessions in 24 hours. Tell your ops lead one more thing: an automatically paused agent does not come back on its own. It stays paused until an administrator resumes it, so plan for who will do that.